**My organization: the value to look for after saving**

**My organization** is what **Case review by** should read after you save a workspace with a customer-owned bucket in the Claude Console. Look for it in the workspace's side panel on the Workspaces page. Under Enterprise Frontier Safeguards (beta), that save turns Anthropic Human Review off, which can take up to 2 hours. If the value is different, open the workspace on the **Data retention** page and click **Save** again, even with nothing changed. Contact your Anthropic account team before sending real traffic if you can't save or the value still doesn't match.